There is no need to construct a second client just because one Claude API call should wait 5 seconds and retry five times while the rest keep their usual settings. The Anthropic Python SDK handles this case with `with_options()`, placed between the client and the call. Afterward the client behaves exactly as it was first configured.

```python
import anthropic

client = anthropic.Anthropic(timeout=20.0)

client.with_options(timeout=5.0, max_retries=5).messages.create(
    model="claude-opus-5-6",
    max_tokens=1024,
    messages=[{"role": "user", "content": "Ping"}],
)
# client still has timeout=20.0
```